**`This command's variables and substitutions expand to more text than the permission check reads, so it was not run`**

Claude Code shows this error for a command whose variables and substitutions, once expanded, produce more text than its permission check reads. The command is not executed. To get past it, ask Claude to use fewer variables and substitutions, or shorter ones.